**Architecture decision record: one session or two for a delivery-status agent (Claude Managed Agents, beta)**

*Context.* The agent reads carrier webpages, which outsiders can write, and then updates order records.

*Option A: one multiagent session with three agents.* The session runs a lead agent that has no built-in tools and names two others in the `predefined_agents` list of its `subagents`. The fetcher holds `web_fetch` and `web_search` and nothing else, with `allowed_domains` on each. The writer holds the tools that write files, run commands or change records, and no web tools.

This option leaves gaps. The fetcher returns short results in the format its system prompt requests, yet those results derive from untrusted pages, and the lead can forward their text to the writer. The writer's tools would have to stay on `auto` or `always_ask`. The fetcher could also send some of what it reads to sites on its `web_fetch` list, or to the search provider inside its queries. All three agents share the sandbox, its files and the vault credentials, so only tools and conversations are kept apart.

*Option B: two sessions.* Each has its own environment and its own vault. Our application sits between them and passes fixed fields only, such as an order ID.

*Decision.* Option B, because it is the stronger split.

*Consequence.* We treat the two workloads as different trust levels and give each a separate workspace. Each authenticates with a Workload Identity Federation rule enabled in its workspace only, falling back to an API key scoped to that workspace. A credential spanning both is rejected, since access to several workspaces lets a workload act in any of them. On Claude Models on Google Cloud (Anthropic managed), we would use separate projects, because an IAM role covers every workspace in one.